**I have a hard, somewhat fuzzy project for Claude Fable 5, tougher than anything I gave older models. Do I need to break it into pieces myself before handing it over?**

You can give Claude Fable 5 the scoping job too. For a task harder than you would assign to prior models, ask it to do three things: scope the task, ask you clarifying questions, and then carry the task out.

The questions give you a chance to resolve the fuzzy parts before the work proceeds. It also helps to say why you want the project done, because Claude Fable 5 tends to perform better when the prompt states the intent behind a request:

```text
I'm working on [the larger task] for [who it's for]. They need [what the output enables]. With that in mind: [request].
```